**I seem to remember the Zoom plugin's iOS Video SDK skill ships a short checklist for preflight and debugging. Is that right?**

That's right. The `zoom-video-sdk-ios` skill, which belongs to the partner-built Zoom plugin in Anthropic's knowledge-work-plugins GitHub repository, includes a file named `RUNBOOK.md`. The skill lists it under its Operations heading and describes it as a "5-minute preflight and debugging checklist." It is linked separately from the skill's numbered "Start Here" reading order, whose last item is a different file, `troubleshooting/common-issues.md`.